**My Claude API error dashboard is green, but users keep reporting blank replies. What is my monitoring missing?**

It may be missing refusals. When a safety classifier, a check that runs on requests and responses, declines a request, the Claude API returns HTTP 200 with `stop_reason: "refusal"`. Error rates don't include those responses, so they need counters of their own.

Keep two logs. One records every refusal. The other records every response served by a fallback model, meaning the second model that received the request after the first one declined. Set your alert on the gap between the two counts, which shows refusals that no fallback answer matched.